`:rawPredict` is the suffix at the end of the Agent Platform endpoint URL that receives requests for Claude Models on Google Cloud (Google managed), the Claude offering Google operates. It has a counterpart for streaming, `:streamRawPredict`, which takes its place at the end of the URL when the request is a streaming one.